The `execution_identity` role of a Claude Managed Agents agent on Claude Platform on AWS can be set only when the agent is created, and the Claude Console cannot set it. This IAM role is what scheduled deployments (beta) use to create their sessions. For an existing agent that has no role, the path forward is to create another agent with one.